The dcf-model skill in Anthropic's anthropics/financial-services GitHub repository gives Claude a four-step row planning process for laying out a discounted cash flow spreadsheet. All headers and labels are written first. All section dividers and blank rows come second. Formulas come third, using the row positions that are now locked, and they are tested immediately after creation. The skill likens this order to construction, where pouring the foundation before building walls yields a stable structure. In Excel terms, writing formulas and then adding headers makes the formulas break.